**Standing and voting rights in MCP working groups and interest groups**

The Model Context Protocol (MCP) project organizes community work into working groups, which build concrete solutions, and interest groups, which identify and discuss problems. People involved in either kind of group sit at one of four participation levels.

An Observer is anyone interested in following the work. Observers have read access, may attend meetings, and take a limited part in discussion. A Participant contributes actively to group discussions, can propose agenda items, and takes part in async votes. A WG Member is a sustained contributor with demonstrated expertise and is counted for quorum, which applies in working groups only. At the top is the Lead, called a Facilitator in an interest group, who provides operational leadership by setting the agenda, facilitating and escalating.

The WG Member tier belongs to a single group. It is separate from the project-wide Member role, and either one can be held without the other. Interest groups mostly run with Observers, Participants and Facilitators, although one whose work warrants formal decision-making may adopt the WG Member tier.

The tier matters because of how working groups decide. Their decisions are binding within scope and move through three steps, each tried before the next: lazy consensus, a formal vote, and escalation to Core Maintainers. In a formal vote, quorum is 50% of active WG Members. A simple majority carries routine matters, while a scope change needs two-thirds. Core Maintainer feedback is advisory unless it is explicitly stated as binding, and each vote is documented with its rationale.

Interest groups work by rough consensus and produce non-binding output. An interest group that has adopted the WG Member tier may use the same three steps for its internal decisions.